A product manager wants to find the meeting where her team argued about onboarding, but she remembers only the topic and not the title or host. She wonders whether the search in her Claude setup simply matches fields such as names and dates.

Her setup is the partner-built Zoom plugin in Anthropic's knowledge-work-plugins repository. Its `zoom-mcp` skill guides use of Zoom's hosted MCP server, which exposes meeting data to AI agents as tools. According to that skill, the `search_meetings` tool uses AI Companion retrieval rather than a plain metadata filter, and the skill describes the capability as semantic meeting search.

Useful results depend on account features such as Smart Recording and Meeting Summary, which do not replace the required OAuth scopes. For the shape of a response and for scope behavior, the skill tells Claude to treat the live MCP server as authoritative.